To look up a firm's deals from Claude, there are two tools, `search_deals` and `get_deal`. Company records have a larger set of four: `get_company`, `search_companies`, `list_companies` and `list_company_tags`. All six appear in the tool list of Metal, the Claude marketplace listing on claude.com with the tagline "Access your deal intelligence".